**One of our incident channels is restricted. I was going to have the handoff quote the key messages so everyone can read them, and name the affected customer in the weekly summary. Does the oncall-handoff template go along with that?**

It goes the other way on both points. The report template of the `oncall-handoff` skill, in the claude-tag-oncall plugin, says to link to restricted incident channels rather than quote them, so the report carries a link in place of the messages. It also says no customer names and no individual names in the weekly digest. That digest is the template's compact variant, written for a broad audience, sized to fit one screen and grouped by service. The ban on names is stated for the digest; the full report's header still has Outgoing and Incoming name lines.